Halfway through an afternoon session, Diego, a data analyst, realizes he asked for the wrong quarter's report. The export is already running in the background on an MCP server, a tool server connected to Claude Code, and Claude has moved on to other work. He wants to find the job and cancel it.

The place to do both is `/tasks`:

```
/tasks
```

In Claude Code, `/tasks` is where MCP tasks can be seen and stopped. An MCP task is a tool call that the server runs as a task and that Claude Code sends to the background right away, so Diego's export is listed there and he can stop it. Anthropic announced MCP tasks on Nov 6, 2026, as a public beta in the Claude Code terminal.